**Before I write a paging loop around `ant`: when a Claude API list comes back in several pages, who fetches the rest, me or the tool?**

The tool does. `ant`, Anthropic's command-line interface for the Claude API, paginates list endpoints automatically, so the loop you were about to write is unnecessary.

Automatic pagination is one of the points on which `ant` improves over calling the Claude API with `curl`. The others are request bodies built from typed flags or from YAML on stdin in place of hand-written JSON, `@path` references that inline a file's contents into a string field, and a built-in `--transform` query that extracts response fields without a tool such as `jq`.